To catch surprises, a developer at an electric utility saves a nightly dump of Claude's Slack configuration and compares it with the previous night's by hand. After a week in which both a script and several admins made edits, the comparison is long and hard to tie to any single edit.

The Claude Tag Activity Feed events fit this need. They show which settings a change touched, so they are the way to check what changed when debugging the Claude Tag API. The developer can look at the events for the edits in question and see the settings involved, with no hand comparison.

A companion check covers the current state: reading what applies in a channel shows each setting and where it comes from. The Claude Tag API is in beta and is available to Claude Enterprise organizations only.